The `aiplatform.googleapis.com` service is turned on near the end of enrolling a project in Enterprise Frontier Safeguards (EFS) on Claude Models on Google Cloud (Google managed). EFS is a beta feature, called Preview by Google Cloud, that keeps retained prompts and responses in the platform's own bucket. Turn the service on once your Anthropic account team confirms that Google has enrolled the project. At the same stage, enable the Claude models that you'll use in Model Garden. Then wait 15 minutes before you send requests.